**Since when has a Claude Max subscription worked with Claude Code? I had it in my head that Pro was supported first.**

Max came first. Claude Code 0.2.96, released on May 1, 2025, made it possible to use Claude Code with a Claude Max subscription, and the release note pointed to https://claude.ai/upgrade. That was three weeks before Claude Code became generally available in version 1.0.0 on May 22, 2025.

Claude Pro subscriptions followed in version 1.0.11 on June 4, 2025, the release that also added the `/upgrade` command for smoother switching to Claude Max plans.